**Got a Claude Managed Agents session object in Python. How do I actually say something to the agent?**

Send the session an event of type `user.message` through `client.beta.sessions.events.send`. The first argument is the session's ID, and `events` is a list. The message's `content` is itself a list of blocks, with your words in a `text` block:

```python
prompt = "Subject: " + ticket["subject"] + "\n\n" + ticket["body"]
client.beta.sessions.events.send(
    session.id,
    events=[{"type": "user.message", "content": [{"type": "text", "text": prompt}]}],
)
```

In this example, `ticket` is a dictionary holding a support ticket's subject and body, and `session` is the object returned by `client.beta.sessions.create`. The agent's answer can be read afterward from the session's `agent.message` events with `client.beta.sessions.events.list`.